If every call to Claude Sonnet 4.5 on an Anthropic-operated platform fails, editing the prompt or parameters won't help, because no request to that model succeeds there. A team that reaches Claude through a partner-operated platform has a separate question to answer, since partners set their own schedules for taking models out of service. The status that explains the failures is retirement: Claude Sonnet 4.5 is retired on Anthropic-operated platforms, and all Claude API requests to a retired model fail.